`tool_search_tool_result` is the block type in which Anthropic's built-in tool search tool delivers results in Claude API responses. It's a server-side format, used internally by that tool. An application passes the block back untouched in the message history when it receives one, but doesn't build one for a search tool of its own. A custom client-side implementation of tool search always answers with the standard `tool_result` format, putting `tool_reference` blocks in the content to name the tools it found.